# Worked example: a text slide with a list, a caption and notes

Suppose a user asks Claude for a widescreen slide with three bullets, a caption lined up under a rule, and talking points for the presenter. Anthropic's `pptx` skill (anthropics/skills) shapes each step of the `pptxgenjs` script.

The script begins with `require('pptxgenjs')` and no install step. The skill says the library is preinstalled in its sandbox, and `npm install pptxgenjs` is run only if that require fails.

Before any slide is added, `pres.layout` is set to `LAYOUT_WIDE`, which measures 13.3" × 7.5". Skipping this would leave the default `LAYOUT_16x9`, only 10" × 5.625". A shape placed at x = 11" would still be written to the file, since coordinates are not clamped, but it would not be on the slide.

For the list, each item gets `bullet: true` and no typed `•`, which would render as a double bullet. The first two items also get `breakLine: true`; the last does not. Gaps between bullets come from `paraSpaceAfter`, because `lineSpacing` produces huge gaps.

The caption is not a placeholder, so it carries two extra options:

```js
addText("…", { isTextBox: true, margin: 0 })
```

`isTextBox: true` makes no visual change, but without it the shape lacks `txBox="1"` and screen readers announce the text as a "graphic". `margin: 0` removes the text box's built-in padding so the caption aligns with the rule at the same x.

The talking points go in `slide.addNotes("...")`, as plain text and once for the slide, never in a text box on the slide.

To render the result, the skill supplies a LibreOffice wrapper, because bare `soffice` hangs in its sandbox:

```
scripts/office/soffice.py --headless --convert-to pdf deck.pptx
```